**"Parts" in Claude messages**

"Parts" is another name for the blocks in a Claude message's `content` list. The Claude Academy course on Claude with Google Cloud's Vertex AI notes the term while showing an assistant message that uses a tool. A text block, which holds human-readable text, is a part. So is a ToolUse block, which tells the developer's code which tool to call and with what parameters. An assistant message with one of each has two blocks, or equivalently two parts.